A real estate agent has six prompts that Claude runs on a schedule, from listing digests to follow-up drafts. Every morning she opens each run one by one just to learn whether something went wrong, and she keeps a sticky note of the ones she has already read.

The sidebar in Claude Desktop on third-party (3P) already shows this. Each scheduled task in the Claude tab that is turned on has its own row there. The row is marked when the task's latest run failed, is waiting for the user, is unread, or is running, so she can see how the run went without opening it.

The rows cover tasks that are turned on, and the marks describe the latest run. The **Scheduled** page and each task's page also show the status of the latest run, such as **Needs input**.